Up-to-date travel facts and a formatted spreadsheet do not have to be separate jobs. One request can yield both the online research and a file with working formulas, embedded photos of each place and conditional formatting such as color-coded ratings. The Claude app does the two tasks at the same time, designing the sheet while it gathers information. Searching depends on Web Search being switched on in the chat bar, except in the new Claude experience, where no toggle exists.